**The lockout trigger in the machine decision**

Lockout appears in the machine decision on the short Operations page under defined conditions. The machine decision is the entry, under Today's decisions, for the worst asset by downtime month to date, and the page comes from the morning-plant-pulse skill in the Claude for Manufacturing plugin. One trigger is that the asset is on the lockout list or under repair. The other is that its records show a repeat failure or a seizure and it has not been diagnosed since.